Conversation history and other context have to compete for room with every token of a Skill's instructions once Claude has read them in. An author might assume that length is harmless because only a Skill's name and description are pre-loaded at startup, but that holds only until the Skill is used. After loading, the full text counts. This competition is why conciseness remains a core principle for the `SKILL.md` file of an Agent Skill.